While writing validation code for a library catalog's browser agent, Amara needs to know which fields she must see when the agent looks up an element by describing it, and which may be missing.

The type she is checking is `BrowserFindInput`, the input of the browser toolset's `find` action in the Claude Messages API. It has two fields. `query` is a required string holding a natural-language description of the element or elements to find. `tab_id` is optional and may be a string or null; it names the tab to act on, and the active tab is used when it is omitted.

Both of these inputs fit the type:

```json
{"query": "search bar"}
```

```json
{"query": "search bar", "tab_id": null}
```

Amara's validator should reject an input that lacks `query` and accept one that lacks `tab_id`.